**Four actions in Claude's browser toolset ship turned off. Is it one blanket security rule, or is there more to it?**

There are two separate rationales, one for each pair. In `browser_toolset_20260801`, `javascript_exec` and `file_upload` default to `"enabled": false` because of what they let Claude do: a manipulated page would have more powerful actions to steer it toward. The log readers, `read_console` and `read_network`, are off because of what they let Claude see, since they bring more page-controlled content into its input. They have a practical reason as well, which is that some browser automation stacks can't supply console or network logs. The remaining 27 members are enabled by default.